**Allow and block both match the same request in Claude Tag. Doesn't block always win?**

Only at the same level. When several domain entries (a Bundle's per-host allow or block rules) or credentials match a request, the Bundles attached to the channel come ahead of the Bundles attached to its workspace. A block entry beats the alternatives only within one level.

Take `uploads.example.com`. If two Bundles on one channel disagree about it, the block applies. If the workspace's Bundle blocks it and the channel's Bundle allows it, the channel's allow applies. Keeping a host blocked everywhere therefore means checking every Bundle. The Claude Tag API, in beta for Claude Enterprise organizations only, can list each Bundle's entries.